**A 400 error after requiring a tool call**

A Messages API request that demands a tool call fails with a 400 error when it targets Claude Opus 5.6 or 5.5, Claude Sonnet 5.6 or 5.5, Claude Fable 5.2 or 5.1, or Claude Mythos 5.2 or 5.1, whatever the thinking settings. The rejection covers both ways of demanding a call. One leaves the pick to Claude and is written `tool_choice={"type": "any"}` in Python. The other allows only one named tool, as in this line, which Claude Opus 5 accepts unless manual extended thinking is enabled:

```python
tool_choice={"type": "tool", "name": "send_email"}
```